Reducing bias is the reason given for putting a diverse panel on an interview, since such a panel brings multiple perspectives. A companion rule says that candidates should be rated against rubrics and that gut feelings should not be the basis for a score. Both recommendations appear among the design principles of the interview-prep skill in Anthropic's human-resources plugin.